After reviewing Claude's first approach, a Claude Agent SDK app may want to start auto-accepting file edits in the same session. The permission mode can be changed mid-session, and the new one takes effect right away. In TypeScript the call is `setPermissionMode()` on the value returned by `query()`, shown below. Python does it with `await client.set_permission_mode("acceptEdits")`, where `client` is a `ClaudeSDKClient`.

```typescript
import { query } from "@anthropic-ai/claude-agent-sdk";

async function main() {
  const q = query({
    prompt: "Help me refactor this code",
    options: { permissionMode: "default" }
  });

  await q.setPermissionMode("acceptEdits");

  for await (const message of q) {
    if ("result" in message) {
      console.log(message.result);
    }
  }
}

main();
```